**Overriding a shared connection with your own in Claude Code**

A server that you registered for all your projects ranks last when names collide, so the project's shared server of the same name is used ahead of it. Ranking above both is a server that you added just for yourself within this particular project. Claude Code applies this order to same-named MCP servers, using only the highest-ranked one. The exception is a server your organization deploys through managed settings, which is used over all three.